**We ship Claude Code to our engineers through our own internal distribution. I set `DISABLE_AUTOUPDATER`, but people can still run `claude update` and jump ahead. What am I missing?**

`DISABLE_AUTOUPDATER` switches off background updates, which leaves the manual route open. What you want is the `DISABLE_UPDATES` variable, set in place of `DISABLE_AUTOUPDATER`. It goes further and also blocks the `claude update` and `claude install` commands.

Your situation is the one it's meant for: you distribute Claude Code through your own channels and need everyone to remain on the version you hand out.